**Repairing a broken marketplace registry in Claude Code**

*Q: known_marketplaces.json is broken and plugin installs fail. Fix?*

Start by opening `~/.claude/plugins/known_marketplaces.json`, the file where Claude Code registers the plugin marketplaces you've added. If the error was `Failed to load marketplace configuration`, repair the JSON. If it was `Marketplace configuration file is corrupted`, correct the entries that the message names as not matching the registry schema.

When the file is beyond repair, reset it. Either delete it or make this its whole content:

```json
{}
```

Don't leave it empty, because an empty file fails to load too. After the reset, add each marketplace back with this command, once per marketplace:

```bash
claude plugin marketplace add <source>
```